The ID of a Claude Tag Bundle credential isn't permanent. In the Claude Tag API (beta, Claude Enterprise only), a credential gets another ID when a person replaces its secret in claude.ai. A `404` on the old ID therefore doesn't show that the credential was deleted. List the Bundle's credentials and look for an entry with the same name and hosts.